With `service-account-key.json` on disk and the Bundle ID `capp_011CZkZjLP1cWxj5EtMmdgbq` at hand, a Python developer can store the key as a Claude Tag Bundle credential in one call. The file's text becomes `key`, the Bundle ID is passed first by position, and the returned object exposes `id`. The Python SDK method is `client.beta.organization.claude_tag.bundles.credentials.create`, part of the beta Claude Tag API for Claude Enterprise organizations only.

```python
from pathlib import Path
import anthropic

client = anthropic.Anthropic()
key_text = Path("service-account-key.json").read_text()

credential = client.beta.organization.claude_tag.bundles.credentials.create(
    "capp_011CZkZjLP1cWxj5EtMmdgbq",
    display_name="Cloud Storage reports",
    allowed_hosts=["storage.googleapis.com"],
    auth={
        "type": "gcp_service_account_key",
        "key": key_text,
        "scope": "https://www.googleapis.com/auth/devstorage.read_only",
    },
)

print(credential.id)
```